**Code review question: a colleague's token rotation change modifies `docker-compose.yaml`. Shouldn't a one-time rotation stay out of that file?**

The file is the right place for it. In a Docker Compose deployment of MCP tunnels on Claude Platform (research preview) with programmatic access, you rotate the tunnel token by incrementing `--token-version` in the `setup` service's command. That value is edited in `docker-compose.yaml`, rather than supplied on the command line, so that the new number persists for future runs of the setup component.

A correct change raises the integer, for example `--token-version=1` becoming `--token-version=2`. The setup binary refuses to rotate when the value hasn't changed, so the next rotation needs another increment in the same place.